The server half of a rollback went through for a crossword-construction app, yet the places where its agents run commands are still shut down. The app keeps separate environments for staging and production on Kubernetes.

In self-hosted Claude Managed Agents, the sandbox chart is deployed as its own step, only after Helm succeeds with the old server chart. Run it in the second terminal, the one used to deploy the server chart from the old archive's top directory:

```bash
helm upgrade cma kubernetes/chart --namespace cma -f cma-values.yaml --wait
```

In this example, the Helm release name is `cma`, the namespace is `cma`, and the sandbox values file is `cma-values.yaml`. Every environment needs its own run of the command, with its own release name, namespace and sandbox values file. The crossword team runs it twice.